`anthropic-efs-ingest` and `anthropic-efs-read` are the source identities of two separate roles in Anthropic's Enterprise Frontier Safeguards (EFS) CloudFormation template for a customer-held S3 bucket. The first goes with `anthropic-efs-${RoleDigest}-ingest`, which can put objects, abort multipart uploads and list their parts under `slab/` and `media/`. The second goes with `anthropic-efs-${RoleDigest}-read`, which can get and list objects and versions under `slab/`, `media/` and `slab-manifest/`. RoleDigest is the stack's 20-character value, and every grant extends to the matching folders under `safeguards-data/`.